**Q: I'm new to this. I'm building a web app on the TypeScript Agent SDK, so nobody is sitting at a terminal to approve tool use. How do I supply my own approval logic?**

Write a `canUseTool` callback. In the Claude Agent SDK for TypeScript, `CanUseTool` is the type of a custom permission function, and it replaces the interactive permission prompt. The SDK calls it when the permission evaluation flow resolves to a prompt, and your function returns an allow or deny result.

```typescript
// askInMyUi is your app's own function
const canUseTool: CanUseTool = async (toolName, input) => {
  const approved = await askInMyUi(toolName, input);
  return approved
    ? { behavior: "allow" }
    : { behavior: "deny", message: "User declined" };
};
```

It doesn't see every tool call. Calls already approved by an allow rule or by the permission mode run without it.